**Pairing calls and results in a session log**

A log viewer that treats the next event after a tool call as that call's outcome will mislabel entries once async tools are on. In such a Claude Managed Agents (beta) session, the agent can respond to messages while a tool is still running, and unrelated events can land between a call and its result. Adjacency on the stream therefore proves nothing. The reliable link between the two events is the call's ID, which the client uses to match them.